**Q: If my Claude for Legal skill would get something wrong but the plugin's guardrails fix it before the user sees it, that's the system working as designed, isn't it?**

The contributing guide for anthropics/claude-for-legal says otherwise: it calls that situation a "design smell." Its core principle is that a skill's SKILL.md encodes the right behavior, and the shared guardrails in the plugin's CLAUDE.md are the net. The SKILL.md should tell the model directly what to do, leaving the guardrails to catch what it missed.

The guide's reasoning is that every rescue relies on the guardrail firing consistently. On a bad run, with a weaker model, with a terser prompt, or when a future editor reads only the skill text, the rescue doesn't happen.